The message pattern of async tools on the Claude Messages API has five stages, on select models such as Claude Sonnet 5:

1. Claude calls the slow tool with a `tool_use` block.
2. The application starts the work and replies at once with a `tool_result` block that has `status: "running"`.
3. The conversation continues: Claude can make other calls and reply to the user, then it waits or ends its turn.
4. The application sends the outcome in another `tool_result` block for the same call.
5. Claude answers.